Claude Fable and Claude Mythos models can't be used with structured outputs in an organization that has customer-managed encryption keys (CMEK) on Claude Platform. The shutoff applies to the CMEK organization and includes setting `strict: true` on tools. Such an organization has to pick a different model when it needs structured outputs. On those other models the feature stays available, and whatever it stores at rest is encrypted with the customer's key.